The threat model of openshell-policy, in anthropics/claude-quickstarts, protects where a Claude Managed Agents session's tools can send and fetch data over the network. It names whom it trusts. The policy owner is trusted with what each kind of agent may ever reach. The operator and the agentpolicy account are trusted with everything on the sandbox host short of widening a ceiling, the signed maximum access. OpenShell is trusted to enforce the policy it is given and log what it decided, and the Managed Agents API to report a session's agent truthfully.